**How long does the Compliance API Activity Feed keep events, and how fresh is it?**

*I'm planning a job that polls for organization events. How much history can I expect, and is there a long delay before new events show up?*

The Activity Feed, the part of Anthropic's Compliance API that logs who did what and when in your organization, retains 6 years of activity. A new event becomes queryable within 1 minute of occurring, so your polling job should allow up to a minute of lag. The 6 years is a ceiling: history generally starts no earlier than the point when the Compliance API was first enabled for your organization, with Access Transparency events as an exception.